A third workspace, account, project, or subscription holds a company's own Claude usage when it offers zero data retention (ZDR) to its customers, apart from the two that carry eligible and ineligible customer traffic. A company that plans to adopt Enterprise Frontier Safeguards uses a separate organization for its own usage instead, which means moving that traffic only once. Plan the setup of that organization with the Anthropic account team before creating it, since a new organization might start without Legacy ZDR.